A developer whose Claude API conversation keeps growing has to pick a way to manage context. If the goal is simply to keep a long-running conversation manageable, the usual first choice is server-side compaction. When the application must decide more precisely what is removed, for instance clearing stale tool results or earlier thinking blocks, the better match is the beta context editing feature and its clearing strategies.